# Troubleshooting: a personal settings change is missing from the Claude compliance feed

**Symptom.** A user changed a personal setting, but `GET /v1/compliance/activities` in the Compliance API returns no matching `claude_user_settings_updated` activity.

**Check 1: is the setting one that gets recorded?** This activity type does not track every personal setting. Only these fourteen produce a record:

- `account_advisor_memory_enabled`
- `analysis_tool_enabled`
- `artifacts_enabled`
- `claude_code_pr_steward_enabled`
- `claude_code_pr_steward_instructions`
- `claude_code_workflows_enabled`
- `cli_op_permissions_enabled`
- `conversation_preferences`
- `cowork_global_instructions`
- `enabled_saffron`
- `google_calendar_integration_enabled`
- `mcp_tools_enabled`
- `past_chat_search_enabled`
- `web_search_enabled`

A change to anything else leaves no record, which is expected behavior.

**Check 2: was it memory or past chat search?** The memory setting goes by the name `enabled_saffron`. Both it and `past_chat_search_enabled` come with a condition: a change is recorded only when the setting was saved for one organization.

**Check 3: are you looking in the right field?** The changed setting is not named at the top level of the activity. It sits in the required `updates` array, where every entry has a `type` for the setting and may have a `previous_value` and a `current_value`, either of which can be null. Toggles such as `artifacts_enabled` and `analysis_tool_enabled` carry booleans.

**Related symptom: the feed shows a setting that is not on the list.** Older events may name other settings. An entry for `full_name` or `display_name` (string values), or for `latex_enabled` or `chat_suggestions_enabled` (boolean values), is still a valid shape for `updates`, so a parser should accept it.

**Check 4: did you finish paging?** A page can hold fewer than `limit` activities while `has_more` is `true`. Continue until `has_more` is `false`.